**Starting a session on version 1 of an agent**

To run a Claude API session (in beta) on one particular version of an agent, the request must name both the agent's ID and the version number. That makes the value an object. The `ant` CLI takes objects either as strict JSON or in a looser YAML-like form without quotes on keys, and this example uses JSON:

```bash
ant beta:sessions create \
  --agent '{"type": "agent", "id": "agent_011CYm1BLqPXpQRk5khsSXrs", "version": 1}' \
  --environment-id env_01595EKxaaTTGwwY3kyXdtbs \
  --title "CLI docs test session"
```

The object goes in `--agent`, the structured flag of `ant beta:sessions create`.